A member signs in to a connector and Claude calls one of its tools through a Claude Enterprise MCP tunnel. The `mcp-proxy` log might then show a `401` from before sign-in, which is harmless, and a `200` or `202` at the time of the request, which proves the tunnel works. Any other code for the call, or a missing `request completed` line, calls for tracing the failure. These codes are your MCP server's response, logged in `status` on the line whose `request_host` is the connector's hostname.